A customer-support chatbot has a settings screen with a hand-typed list of Claude model names. An administrator picks one, and the Claude API answers with a 404. The developer cannot tell whether the name is wrong or the company simply lacks access, and has started firing test prompts at each entry to see which ones work.

The Claude API answers the question directly. This call shows which models the organization can use:

```
GET /v1/models
```

It is useful here because the 404 `not_found_error` looks the same for a model that does not exist and for one the organization cannot use. Comparing the failing ID with the result can expose a typo, such as a dot in place of a hyphen. The same result can also fill the settings screen in place of the hand-typed list.